A region override set for Claude Opus 5.5 or Claude Sonnet 5.5 can carry over to the matching 5.6 model in Claude Code on Google Cloud's Agent Platform. With no 5.6 override in place, Opus 5.6 takes `VERTEX_REGION_CLAUDE_5_5_OPUS` and Sonnet 5.6 takes `VERTEX_REGION_CLAUDE_5_5_SONNET`. This inheritance doesn't happen if that 5.5 value is global while `CLOUD_ML_REGION` is set. To give a 5.6 model its own region, set `VERTEX_REGION_CLAUDE_5_6_OPUS` or `VERTEX_REGION_CLAUDE_5_6_SONNET`, which Claude Code added in v2.1.354.